Escalation and supervision wording in the practice profile, the configuration file of Anthropic's litigation-legal plugin, is tuned to where the user practices. Eight named choices are offered during setup: government, legal aid, clinic, in-house, solo practitioner, small firm of 2–10, midsize firm, and large firm / Am Law. A ninth choice, "Other", prompts a single descriptive sentence, which is matched to the nearest branch. This step is the practice-setting question of the cold-start-interview skill in anthropics/claude-for-legal.